**Do I need a token to mount a public GitHub repo in a session?**

*I believed every GitHub repository mounted in a Managed Agents session required an `authorization_token`, even an open-source one. Still the case?*

Not for public repositories. Version 1.32.0 of the Anthropic CLI (`ant`), released 2026-09-10, added support for mounting public GitHub repositories in Managed Agents sessions without an `authorization_token`. The change named public repositories only, so don't read it as covering private ones.

That release also added auto mode tool permissions for Managed Agents. The release notes for version 1.33.0 (2026-09-15) listed auto mode tool permissions again, but 1.32.0 is where they first appeared.